Information Hierarchy is one of four criteria for reviewing an AI-built interface in the Claude Academy lesson "Discernment for user experience". Its question is: "Is the most important information the first thing users see?" Learners in the "AI Fluency for Builders" course apply it to a clinic app they have rebuilt with AI, after also covering information hierarchy in the design spec that guided the rebuild.